**Does an early long consult leave less room for later ones?**

No. When an executor model asks its advisor for a plan early in a request and for a review near the end, the second consult has as much output room as the first, however many tokens the first one used. The advisor's thinking does take part of the room within each consult, since thinking and text are counted together. The setting that behaves this way is `max_tokens` on the definition of the advisor tool (`advisor_20260301`), a beta feature of the Claude Messages API.